**Q: I want a backup of my Claude memory on my laptop, and I may try another AI service later. How does exporting work?**

Exporting is a copy and paste. First display your memory. In Claude's new memory experience, go to **Settings > Your Claude** and select "Manage" next to **Your memory**, or open **Settings > Memory** in the older Settings layout. You can instead ask Claude in a chat, "Write out your memories of me verbatim, exactly as they appear in your memory." Then copy that text and paste it into a local file on your computer. The file covers both of your goals: keep it as a backup, or bring it to another AI service.